The staging workspace of a campsite reservation bot still writes to the company's Amazon S3 bucket, and the admin wants that to stop. The workspace uses customer-owned storage under Enterprise Frontier Safeguards (EFS), a Claude Platform beta.

In the Claude Console, the admin opens the workspace's Data retention page at https://platform.claude.com/data-controls/retention, selects a card other than **Enterprise Frontier Safeguards**, and saves. With Sealed Safety Data no longer going to the bucket, the workspace leaves EFS.

The choice of card has a side effect: by default, **Anthropic managed** turns Anthropic Human Review back on. Any open Safety Cases should be answered and closed before the bucket is removed, or Anthropic might not read the response file. Once no workspace uses the bucket, it shows as **Draining** and must be kept.